**Is Claude Sonnet 5.6 listed for classifier refusals everywhere? If not, what is?**

Almost, but Amazon Bedrock doesn't list it. Four models are listed for Messages API classifier refusals on every platform: Claude Opus 5.5, Claude Opus 5, Claude Sonnet 5.5 and Claude Haiku 5.5. A classifier refusal is a response with `stop_reason` set to `refusal`, sent when a safety check declines the request.

Besides the Claude API, "every platform" means Amazon Bedrock, Amazon Bedrock (bedrock-runtime), Claude Platform on AWS, Claude Models on Google Cloud (Anthropic managed and Google managed) and Microsoft Foundry (hosted on Anthropic and hosted on Azure).

Claude Haiku 5.5 carries a limit: only client-side fallback and your own retry work for resending a refused request to another model, and a refusal has no fallback credit.